A support engineer named Tomás has been hand-typing a note at the top of every passage in his product-manual search index, things like "this is from the installation chapter." With hundreds of passages, he has fallen behind and wants to know where automation would fit in his pipeline.

Contextual retrieval, a technique from Claude Academy's "Claude with Amazon Bedrock" course, does this job with Claude. It is a pre-processing step in a RAG (retrieval-augmented generation) pipeline, and its position matters:

1. Split the manual into chunks, as before.
2. Ask Claude to add context to each chunk.
3. Store the results in the retriever database.

The context is written after chunking and before storage, so every entry in the database is already "situated" within the larger manual by the time anyone searches it. Tomás no longer writes the notes himself.